**Planning to move Claude Tag sessions onto our own infrastructure. What must be in place for the allow and block lists to keep working?**

An Agent Proxy in the request path. Those lists are a Bundle's domain entries, and they apply only to requests that go through Agent Proxy. In an environment that you host, the sessions must send their requests through one. If they don't, allow entries allow nothing and block entries block nothing.

You can run the proxy yourself. The Claude Code documentation covers this under Self-hosted Agent Proxy at `https://code.claude.com/docs/en/self-hosted-agent-proxy`. The Claude Tag API that manages the entries is in beta and available to Claude Enterprise organizations only.